https://portal.anthropic.com/programs/platform-terms is the Verification Portal address where a company looks for terms that let it offer zero data retention (ZDR) on Claude to its own customers, called end customers. The terms covering end-customer traffic appear under **Platform Zero Data Retention terms**. If nothing shows there, the company asks its Anthropic account team whether it can offer ZDR, which terms apply and how to accept them. A company without an account team asks the Anthropic sales team at https://claude.com/contact-sales.